**Q: I like to start Claude's reply for it by ending the conversation with an assistant turn. Does that trick work together with thinking?**

No. The technique is called prefill: the request ends with a final `assistant` message. What the Claude API does with it depends on the model.

Claude 4.6 and later models, such as Claude Opus 4.6 and Claude Sonnet 5, reject prefill. Claude Mythos Preview rejects it too.

On other models, such as Claude Opus 4.5 and Claude Haiku 4.5, the API serves the prefilled request, but with thinking off. If you enabled thinking on one of those models and a prefilled request shows no reasoning, that is the cause. Remove the final `assistant` message when you want Claude to think.